**Q: Can my organization bring its own encryption key to Claude, or does Anthropic always control it?**

You can bring your own on the Claude Enterprise plan, through a security feature called customer-managed encryption keys. Your organization provisions an encryption key in its own cloud provider and keeps control of that key. Anthropic then uses the key to protect your team's chats, projects, and files in Claude. The roles are split: the key is created and controlled on your side, and Anthropic applies it to that Claude content. Customer-managed encryption keys are among the features that Enterprise adds beyond what the Team plan includes.